Service-run memory tools, instead of a directory mounted in the sandbox, are how an agent reaches a Claude Managed Agents memory store on exactly the platform where memory store requests go out with the `managed-agents-2026-04-01` beta header. That platform is Amazon Bedrock, where the feature is in beta. A developer bringing code from the Claude API should drop `agent-memory-2026-07-22` from those requests and turn to AWS's documentation to configure memory.